A team running a customer-support chatbot rewrote its main prompt last week to stay within its rate limits. Looking at charts in the Claude Console, nobody can say whether the change helped.

The Usage and Cost API, a legacy API supported for Claude Console organizations, allows deeper data analysis than the Console offers. The team can use it to monitor product performance, measure whether a system change improved it, and set up alerting. It also helps optimize prompt caching or specific prompts so that allocated rate limit capacity is used efficiently.

Here the team would query `/v1/organizations/usage_report/messages` with Admin API credentials for periods before and after the rewrite, with `bucket_width=1h` for hourly totals. The report measures uncached input, cached input, cache creation and output tokens, which the team can compare. For new integrations, the Usage and Cost Analytics API (beta) is recommended.